**Q: Where do the skill IDs and subagent IDs come from when an anthropics/financial-services template gets deployed? The agent.yaml only has paths.**

The deploy script, `deploy-managed-agent.sh`, turns those paths into IDs for `POST /v1/agents`. It handles three conventions in the `agent.yaml` manifests:

```
skills: [{from_plugin: ../../plugins/agent-plugins/<slug>}]
skills: [{path: ../../...}]
callable_agents: [{manifest: ./subagents/x.yaml}]
```

With `from_plugin`, the script uploads every `skills/*` under that plugin directory and produces `[{type: custom, skill_id: ...}, ...]`. A `path` entry resolves to `skills: [{type: custom, skill_id: <uploaded-id>}]`. The `manifest` entry under `callable_agents`, which lists the workers an agent can delegate to, resolves to `callable_agents: [{type: agent, id: <created-id>, version: latest}]`.